**Clearing a whole group of sessions**

Emptying a group such as `Completed` in Claude Code's agent view (`claude agents`, research preview) doesn't require deleting rows one at a time. Move the selection to the group's header, press `Ctrl+X`, and confirm. Sessions that Claude Code refuses to delete are left in place. If you later need one of the removed conversations, its transcript is still stored locally, and `claude --resume` gives you access to it.